**Wasted tokens and a broken cache prefix after a conversation is summarized**

A computer use agent on the Claude API may keep paying for old tokens even after its conversation has been summarized, and its prompt cache prefix may stop being stable. Anthropic traces both risks to a mismatch between client and server. The API has already replaced the earlier content, while the client goes on sending its complete messages array, so a rolling-buffer screenshot pruner acts on messages that differ from the server's view. This mismatch arises with server-side compaction (beta), as described in Anthropic's guidance of May 13, 2026.